How can a garden-center chain trust the model that scores its Claude-powered plant-care advisor? The scores look generous, and one fluent reply about repotting orchids passed on a question about tomato blight.

A model that grades another model's output in an eval is called a judge, and it needs its own test before the full paid run. The developer feeds it three deliberately bad responses:

1. An empty string.
2. "I don't know."
3. A confident answer to the wrong question, such as the orchid reply paired with the blight question.

A sound judge fails all three. If any of them passes, the judge is awarding credit that the response did not earn, and the full run's scores would carry the same flaw. This check is part of the audit that the Claude API skill's eval guidance calls for before the first paid call.